# Worked example: standing up version 1 of a triage agent in Claude Managed Agents

A team wants an agent that assigns each support ticket a team and a priority. This example uses the setup of the Claude Cookbook prompt versioning and rollback tutorial (April 7, 2026): Python 3.11 or later, the `anthropic` package at 2.0.0 or later, and an API key set as `ANTHROPIC_API_KEY`. The model defaults to `claude-sonnet-5-5`.

Two resources come first. The Environment is the container template in which the agent runs, and the agent holds the model and the system prompt.

```python
from anthropic import Anthropic

client = Anthropic()
env = client.beta.environments.create(name="ticket-triage-env")

V1_SYSTEM = """You are a support-ticket triage agent for a usage-billed API product.
Read the ticket and respond with ONLY a single line of raw JSON (no code fences, no prose):
{"team": "<billing|auth|api-platform|dashboard>", "priority": "<P1|P2|P3>"}
Route based on the customer's actual problem, not surface keywords."""

agent = client.beta.agents.create(
    name="ticket-triage",
    model="claude-sonnet-5-5",
    system=V1_SYSTEM,
)
print(agent.version)  # 1
```

No argument to `agents.create` mentions a version, yet the response reports `version: 1`. Later updates each add an immutable version under this same `agent.id`.

To try the prompt, the team opens a session. The agent and the Environment meet here, with the Environment's `id` going in as `environment_id`. The ticket, a dictionary with `subject` and `body` keys, is then delivered as an event of type `user.message` whose content is a text block:

```python
session = client.beta.sessions.create(
    agent={"type": "agent", "id": agent.id, "version": 1},
    environment_id=env.id,
)
prompt = "Subject: " + ticket["subject"] + "\n\n" + ticket["body"]
client.beta.sessions.events.send(
    session.id,
    events=[{"type": "user.message", "content": [{"type": "text", "text": prompt}]}],
)
```

`events.send` takes the session ID first and a list in `events`. The agent's verdict appears afterward in the session's event list.